Being unable to click from a case through to its conversation in a `/claude-api build-eval` report means that the transcripts are missing, and nobody can then audit how the Claude app behaved on that case. The files to restore are `traces/<id>_rep<k>.json`. A variant that shows no data whatsoever has a different cause: its directory lacks `results.jsonl`. Both are required in every variant, whether the directory is `baseline` or `v<N>`.